Aiko wrote a shell script that launches a runner and, on shutdown, stops the whole process group with `kill -- -<pid>`. She assumed that this ends everything, yet her end-of-session cleanup keeps running after the signal.

That behavior is expected on a Claude Code self-hosted runner (self-hosted environments are in public beta on Team and Enterprise plans). The `post-session` lifecycle hook and the Claude session child each run in their own POSIX process group, separate from the runner's. Process-group-wide signals, whether from `kill -- -<pid>` in a wrapper script, shell job control or a group-wide watchdog, don't reach either of them.

Such signals do reach the runner itself and any subprocess in the middle of a `checkout` hook, which deliberately stays attached to the group. Aiko leaves the sessions to the runner's drain, which terminates each session's process tree. The hook's run time is bounded by `--post-session-hook-timeout-sec`.